**Anatomy of a `container.skills` entry**

A `container.skills` entry is the object that selects one pre-built Agent Skill in a Claude Messages API request. It has three fields:

```json
{"type": "anthropic", "skill_id": "pptx", "version": "latest"}
```

`type` carries `"anthropic"` to mark the Skill as Anthropic-managed. `skill_id` holds the identifier, and `"pptx"` is the PowerPoint Skill for creating and editing presentations. `version` chooses the Skill version, with `"latest"` meaning the most recently published one. The request also needs the code execution tool in `tools`.